**Four mistaken beliefs about the cost of legal summarization with Claude**

**"Writing the summary is the expensive part."** In Anthropic's estimate for 1,000 sublease agreements of 300,000 characters, input dominates. It makes up $432.00 USD of the Claude Opus 5.5 total and $54.00 USD of the Claude Haiku 5.5 total.

**"The cheaper model must read fewer tokens."** The estimate gives both models 108,000 input tokens per agreement. The token difference is on the output side, where a summary with its thinking takes 6,200 tokens on Opus 5.5 and 3,100 on Haiku 5.5.

**"Claude Haiku 5.5 has one price."** It has two sets, chosen by prompt length. A prompt of 100,000 tokens or fewer costs $0.10 USD per million input tokens and $0.50 USD per million output tokens. Beyond 100,000 tokens, long-prompt prices of $0.50 USD and $2.50 USD take over. The 108,000-token agreements fall in the second set. Token counting with the `claude-haiku-5-5` model tells you where one of your documents lands.

**"The published totals are what I will pay."** The totals, $556.00 USD on Opus 5.5 and $61.75 USD on Haiku 5.5 at long-prompt prices, are estimates. Output length shifts from one document to another and from one run to the next. A dependable figure comes from your own files. Summarize a handful of them, apply the model's rates from the Pricing page to the token counts of every response, take the mean cost, and multiply it by the size of your collection.